A developer at a travel startup is testing an itinerary-planning agent from her terminal. She sends the first message, then starts watching for output, and the opening part of the agent's work never shows up.

The cause is the order of her two commands. In Claude Managed Agents (beta), a session is one running task of an agent, and it reports its activity as events. Anthropic's `ant` CLI reads them live with `ant beta:sessions:events stream`, which delivers only events emitted after the stream opens. Anything emitted between her send and her stream is missed.

The fix is the stream-before-send pattern. She first opens `ant beta:sessions:events stream --session-id "$SID"`, where `$SID` holds the session ID, and gives it a moment to connect. Only then does she send the kickoff message with `ant beta:sessions:events send --session-id "$SID"`.